Payday at Samir's auto repair garage is next week, and the parts suppliers want their money first. His question is whether he can pay them and still cover his mechanics.

What Claude is told to say depends on the data it has. The ap-processor skill in Anthropic's Small Business plugin proposes a payment run, meaning a batch of vendor bills to pay together. When `cash-flow-snapshot` data is available, the skill instructs Claude to show the balance after the run and whether payroll still clears. Its made-up worked example reports a balance of USD 31,400 after the run and notes that payroll of USD 18,900 clears on the 15th.

When `cash-flow-snapshot` data is not available, the instruction is to say that plainly rather than imply the run is affordable. Samir gets either the remaining balance with a payroll check or a clear statement that the cash data is missing.